**Q: We plan to bundle our connectors into the OAuth app's review. Once the app is approved, the connectors are approved too, correct?**

No. In the Sign in with Claude beta, Anthropic can approve the app without approving a connector, so check each connector's status in the Claude Console afterward.

Before using **Include your connectors** when you publish, test each connector on its claude.ai test page. Also confirm that you can show the Claude sign-in button to everyone as soon as the app's status is **Active**. Anthropic can turn on the **Continue with Claude** dialog box right at approval, and people who sign up through it need that button to sign in again. If you can't commit to that timing, leave the connectors out.